# Design note: a typed wrapper over Managed Agents sessions and deployments

**Scope.** Our internal admin library wraps two beta namespaces of the Anthropic Python SDK, `client.beta.sessions` and `client.beta.deployments`. This note records where one generic wrapper fits both and where it doesn't.

**Shared shape.** Creation, reading and updating look alike. Sessions use `create(**params)` for POST `/v1/sessions`, `retrieve(session_id)` for GET `/v1/sessions/{session_id}` and `update(session_id, **params)` for POST on that same path, and every one of these returns `BetaManagedAgentsSession`. Deployments mirror this with POST `/v1/deployments` for `create`, then `retrieve(deployment_id)` and `update(deployment_id, **params)` on `/v1/deployments/{deployment_id}`, returning `BetaManagedAgentsDeployment`. Updates are POST requests in both cases.

**Difference 1: page types.** `sessions.list(**params)` calls GET `/v1/sessions` and returns `SyncBidirectionalPageCursor[BetaManagedAgentsSession]`. `deployments.list(**params)` returns a `SyncPageCursor`, as do the lists for session events, session resources, session threads and environment work. The wrapper's `list` method therefore cannot declare one cursor type for both.

**Difference 2: removal.** Deployments have `archive(deployment_id)`, a POST to `/v1/deployments/{deployment_id}/archive`, and no listed delete method. The base class will not declare `delete`.

**Difference 3: deployment actions.** Three extra POST methods belong on the deployment wrapper only.

```python
paused = client.beta.deployments.pause(deployment_id)
resumed = client.beta.deployments.unpause(deployment_id)
run = client.beta.deployments.run(deployment_id)
```

Each path is `/v1/deployments/{deployment_id}/` followed by the method name. `paused` and `resumed` are `BetaManagedAgentsDeployment` objects, while `run` is a `BetaManagedAgentsDeploymentRun` and must not replace a cached deployment.